**We've been saving session transcripts for months and nobody reads them. Any use for them?**

They can feed your evals, the test cases that define correct results for your team. Anthropic's "The path to an AI-native SDLC: where and how to start" (December 17, 2026) suggests that teams that save session transcripts point Claude at them and ask how engineers actually used the skill or workflow being evaluated. According to the article, Claude can pull out the tasks people gave it, the places where they corrected it, and which models, settings and costs were involved. Those corrections make good test cases.